Marta runs a small furniture shop and pays for search ads on Google every month. She suspects some of that money is wasted, and she is unsure whether the sales her account reports are counted correctly. She has downloaded her campaign data and wants Claude's help in reading it.

One option in the Claude marketplace is Google Ads Optimizer - Automations.app, a plugin made by Automations.app. Its listing describes three jobs: auditing Google Ads campaigns, validating conversion tracking, and prioritizing profitable improvements. Those map onto Marta's questions about waste, about counting, and about what to fix first.

The plugin works from two kinds of input, either exports or authorized read-only reports. Marta's downloaded data is an export, so she already holds one of them. She would add the plugin with the "Add to Claude" button on its marketplace page.